**Our Google Cloud Storage bucket for Enterprise Frontier Safeguards broke last night. How much time do I have, and can lost data be restored afterwards?**

Get the bucket working again within about 46 hours of the request, and keep each workspace on that bucket. Otherwise you can lose the Sealed Safety Data (encrypted prompts, responses, and model reasoning) that Anthropic couldn't write.

Anthropic retries a failed write, stops by about 72 hours after the request, and then deletes the data. That deletion is final: nobody can recover it, and it doesn't go to Anthropic-managed storage. Work toward the 46-hour mark, not the 72-hour one, and tell your Anthropic account team now. These timings apply to Google Cloud Storage buckets in the Enterprise Frontier Safeguards beta.